A public library's budget for its reading-recommendation kiosk is set a year ahead. The kiosk runs on `claude-sonnet-5-5`, and the developer wants refused questions retried elsewhere. The director agrees on one condition: she must know beforehand which price lists could show up on the invoice.

Server-side fallback does the retrying and bills every attempt at the prices of the model that ran it, with no extra charge. The developer can meet the director's condition by naming the models in the `fallbacks` field. A named list shows in advance which prices can apply to a request.

The trade-off is upkeep. Once the models are listed by name, keeping that list current is the developer's job, so he adds it to his maintenance checklist. Server-side fallback is in beta, with the header `server-side-fallback-2026-07-01`, on the Claude API and Claude Models on Google Cloud (Anthropic managed).